**Q: We run right up against our Claude API rate limits to get full use of them. The 429s get retried anyway, so does it matter?**

It matters for latency. A request that receives a 429 rate-limit error and is retried finishes later than it otherwise would, and those retried requests can become the slow tail of your latency distribution, the p99 tasks. The remedy is headroom: keep normal traffic below your rate limits so that 429 retries don't end up defining the slowest tasks. While you're there, check the SDK client's timeout and retry settings against your latency target, since they also bear on how long the slowest tasks take.